**Reading one agent thread in order**

*Our Claude Managed Agents session uses multiagent orchestration, and the spans from different threads are jumbled together in my observability tool. How do I pull out just one and follow it like a conversation?*

Group the OpenTelemetry spans by `gen_ai.conversation.id`. On Managed Agents spans, that attribute holds the session thread ID, so each group is one thread. Sort the group by start time and it reads as a transcript.

Take care to pick the right ID: `anthropic.session.id` gathers the whole session, with every thread included. To see the messages themselves on the spans, you also need the Full content mode (`content` in the SDK), because the default Metadata only mode doesn't include model prompts and responses.